Controlling who gets in and ending what has already begun are different jobs in Claude Managed Agents (beta). On Claude Models on Google Cloud (Anthropic managed), a session that is mid-task survives the removal of Google Cloud access, and so does a deployment that launches runs on a schedule. Ending them takes the Managed Agents stop steps, such as sending `user.interrupt` and pausing the deployment. The first job, controlling access on this platform, is the one that Google Cloud IAM performs.